**Q: How do I get my MCP server into the official registry? And is it stable enough to rely on?**

Use `mcp-publisher`, the official command-line tool for publishing a Model Context Protocol (MCP) server to the MCP Registry.

As for stability, the MCP Registry is currently in preview. Breaking changes may happen before general availability, and data resets are possible too, so don't treat the current behavior or stored data as final. If something goes wrong while you publish, report it on the registry's GitHub issue tracker at https://github.com/modelcontextprotocol/registry/issues.